# Worked example: one pixel through `convertYUV420ToRGB`

The Zoom plugin's SDK wrappers guide (in `anthropics/knowledge-work-plugins`) gives Qt apps on Linux a function that converts a planar YUV420 frame to a `QImage` in `QImage::Format_RGB888`:

```cpp
QImage convertYUV420ToRGB(const unsigned char* yuvData, int width, int height)
```

Y is luma (brightness); U and V are chroma (color). This example traces pixel (101, 51) in a 640×480 frame, with made-up byte values.

**Find the planes.** The Y plane begins at `yuvData`. The U plane begins at `yuvData + width * height`, an offset of 307,200. The V plane begins `width * height / 4` bytes (76,800) after the U plane's start, at offset 384,000.

**Compute the indices.** The luma index is `y * width + x`, so 51 × 640 + 101 = 32,741. The chroma index is `(y / 2) * (width / 2) + (x / 2)` in integer arithmetic, so 25 × 320 + 50 = 8,050, and that index is used in both the U and V planes.

**Center the chroma.** Suppose the bytes read are 120 for Y, 100 for U and 200 for V. The function subtracts 128 from U and from V, giving U = −28 and V = 72.

**Apply ITU-R BT.601.**

```cpp
int R = qBound(0, (int)(Y + 1.402 * V), 255);
int G = qBound(0, (int)(Y - 0.344 * U - 0.714 * V), 255);
int B = qBound(0, (int)(Y + 1.772 * U), 255);
```

R is 220.944, cast to 220. G is 78.224, cast to 78. B is 70.384, cast to 70. None needs clamping here, but Y = 235 with V = 100 would give R = 375, which `qBound` limits to 255.

**Write the result.** `image.setPixel(x, y, qRgb(R, G, B))` stores the color.